**Q: I assumed a research firm like IDC would have started using Claude in marketing first. Is that how the rollout went?**

No, engineering was the first IDC team to adopt Claude, according to Anthropic's October 28, 2026 article, and the rest of the company followed. The article reported two engineering results. IDC's engineers rebuilt the internal data repository that its analysts use for research in three weeks instead of an estimated three months. Bugs in the code IDC ships had also come down significantly since its engineers began using Claude Code for testing. The three-month figure was an estimate of how long the rebuild would have taken.